Cleaning up old environments or vaults can halt a recurring job in Claude Managed Agents (beta header `managed-agents-2026-04-01`). If a scheduled deployment still references an environment that was archived, or a vault that was archived or cannot be found, its trigger records a failed run and pauses the deployment. Scheduled sessions return only after the resource is repaired, or the deployment is updated to use a different one, and the deployment is unpaused. The run's `error.type` reads `environment_archived_error`, `vault_archived_error` or `vault_not_found_error`.